**Clear attestation: access and placement**

**Clear attestation** is available to any member who can attest on the Security posture page in claude.ai. It is found in the control's details, in the actions menu at the end of the attestation's line. Some attestations show a button with a trash icon where the menu would be; one example is an attestation that has ended on an automatic control or an information-only control. Clearing deletes the attestation's comment, and that cannot be undone.